**What tool search matches against in the Claude Agent SDK**

Tool search is the Claude Agent SDK feature that withholds tool definitions from the context window and lets the agent load tools on demand. Its search mechanism compares each query with two things: the names of the tools and their descriptions. The wording you choose for both therefore affects whether the agent discovers a tool when a task needs it. This covers registered tools from remote MCP servers and from custom SDK MCP servers alike.